# Which directory, which command: a reference card for Compose retries in self-hosted Claude Managed Agents

Troubleshooting self-hosted Claude Managed Agents normally begins by confirming that you run the latest release. Midway through an upgrade or a rollback, that check doesn't apply. For a failed upgrade, read the logs, fix the cause, and start the new release again, knowing that the database migration can safely be repeated.

On Docker Compose, the commands that prepare the new release overwrite the new `.env` and `compose.config.yaml` every time they run. Save your edits to both, and retry in the same terminal.

| Failed command | Fix | Rerun |
|---|---|---|
| `tar` | Fix the cause. | All the preparation commands. |
| `keep-names.sh` or `cp` | Do what the error says. Add database or volume names to the old `.env` only if it asks. | Only those two commands, from the old Compose directory. |

The second row leaves out `tar` because extracting the archive again would erase any fix to the new `docker-compose.yml`.

When the database and volume names have to be recorded again, use a terminal set up as for preparing the new release, and follow this order:

1. **Old directory:** run `docker compose up -d`. The `keep-names.sh` script reads the names from the old containers.
2. **Old directory:** run the script and overwrite the new `.env`, giving the new directory's full path:

   ```bash
   sh "<new-directory>/keep-names.sh" && cp .env "<new-directory>/"
   ```

3. **Old directory:** if the script failed or didn't run the first time, add `cp compose.config.yaml "<new-directory>/"`, or the server starts with defaults and no warning.
4. **New files:** reapply your edits for the new release wherever a file was overwritten.
5. **Old directory:** start the new release, which stops the old stack first.